Spend and Visibility are the two Claude Enterprise rollout decisions that usually escalate beyond the administrator who holds the Owner role. Spend, which covers caps and escalation, typically lands with whoever commits the budget. Visibility, which covers measurement and retention, typically lands with whoever answers for data risk. The other decisions among the five are Structure & Identity, Access and Governance.